The `draft-announcement` command of the partner-built Slack plugin opens by having Claude ask the user clarifying questions. There are five: which channel the announcement should be posted in, who the target audience is, what the key message or call to action is, whether a deadline or date needs highlighting, and what tone fits, with formal, casual and urgent as the choices. Claude is told to skip any question that the context given with the command has already answered.